**Lifecycle of a virtual camera in the Zoom Video SDK on Linux**

A virtual camera feeds video that an application loads or generates into a session. The Zoom plugin's Linux Video SDK guide builds one as a class named `VirtualCamera` that implements `IZoomVideoSDKVideoSource`. Its life runs through these stages.

**Before joining.** The source is attached to the session context, and this has to happen ahead of the join:

```cpp
session_context.externalVideoSource = new VirtualCamera();
```

**Initialization.** `onInitialize` receives an `IZoomVideoSDKVideoSender*`, which the example keeps in the member `sender_`.

**Sending.** `onStartSend` runs a loop while the `sending_` flag is true. Each pass prepares the Y, U and V planes of a YUV420 frame, sends them, and pauses 33 milliseconds, which gives about 30 FPS:

```cpp
sender_->sendVideoFrame(yBuffer, uBuffer, vBuffer,
                       width, height, 0, rotation);

std::this_thread::sleep_for(std::chrono::milliseconds(33));  // ~30 FPS
```

The example declares `bool sending_ = false;` and shows no line that sets it to true.

**Property changes.** `onPropertyChange` is overridden with an empty body in the example.

**Stopping.** `onStopSend` sets `sending_` to false.

**Teardown.** `onUninitialized` clears the stored pointer with `sender_ = nullptr;`.

The frames sent in the loop are YUV420, a format the guide justifies on three grounds. It needs 12 bits per pixel where RGB needs 24, codecs such as H.264, VP8 and VP9 use it as their standard, and the human eye notices brightness more keenly than color.